**Q: Anthropic invented the 4D AI Fluency Framework in-house, right?**

No, two professors created it. Rick Dakan of Ringling College of Art and Design and Joseph Feller of University College Cork developed the AI Fluency Framework in 2023-2024. It came out of their research into how AI tools like Claude were transforming creative and business processes. Anthropic partnered with Dakan and Feller to build the Claude Academy course "AI Fluency: Framework and foundations" on top of that framework, whose four competencies are Delegation, Description, Discernment, and Diligence. The framework has also informed undergraduate and postgraduate courses at both institutions.